While reviewing AWS activity, a cloud administrator named Tobiah notices two patterns. Many of Claude's requests from Slack share one set of temporary credentials, and at some moments the same agent has more than one session open on the role. He suspects a misconfiguration.

Both patterns are expected for an AWS role connected through Claude Tag's federated agent access, which lets Claude use an IAM role in Slack channels. A role session lasts 1 hour, and Claude can reuse a session's credentials for the same agent until shortly before they expire. One agent can also hold several role sessions at the same time.

Tobiah should know about one more behavior before he edits permissions: if AWS keeps answering requests with 403, Claude signs in again within about five minutes. That timing is current behavior and may change.